# How to get ready for Anthropic's Managed Agents workshop

"How to ship and scale agents with Claude Managed Agents" is a webinar from Anthropic that is available on demand. It runs as a hands-on workshop: you build an agent live on your own laptop, and the project is a working incident-investigator agent that you build and ship on Anthropic's Managed Agents platform. Because you are doing the building yourself, the workshop asks for three preparation steps.

**Step 1. Clone the workshop repository.** The repository is found at cwc26.short.gy/workshops.

**Step 2. Enter the repo for this session.** After cloning, run this command:

```
cd cwc-workshops/ship-your-first-managed-agent
```

**Step 3. Have your Anthropic API key ready.** The key is the last of the listed prerequisites.

## What the setup is for

With those steps done, you can follow the build. It covers three kinds of work:

- You define an Agent, an Environment and a Session, which are the core resources of Managed Agents.
- You stream events.
- You wire up custom tools.

All of this work fits in six functions. Anthropic says that you will finish with three things: an agent that is running, the mental model for the server-side loop, and a roadmap to production features.